A second-grade teacher and her husband, who teaches tenth grade, compare worksheets at the kitchen table. Hers need far more room for each response, and she asks how Claude decides how much to leave and whether it will draw boxes.

Anthropic's k12-lesson-plan-creation skill, in the repository anthropics/k12-teacher-skills, settles both points for its Design pages, the fixed printable pages of a lesson. An answer space is white space under its prompt with nothing drawn around it: no border, however faint, no rounded corners and no fill. The skill's guide, claude-artifact.md, tells Claude to size that space by grade. A 2nd grader's answer needs close to three inches, while a 10th grader's needs at least an inch and a half. Her pages would therefore leave roughly three inches of open paper per answer, and his at least half that.